A freelance translator pays for a Claude plan and handles all her client correspondence in Outlook. She has never had an AI assistant inside her mail program and doesn't know where to get one. Her question is simply what the first step is.

To start using Claude for Outlook, the Claude add-in for the Outlook inbox and calendar, she installs it from the Microsoft Marketplace. The add-in is generally available on all paid Claude plans, so her plan includes it. She should check her setup too. Her mailbox must be on Exchange Online whichever Outlook client she uses, and Outlook on Windows or on Mac needs a Microsoft 365 subscription. With those conditions met, the Microsoft Marketplace install is how she begins.